**Handling a port already in use in Claude's quickstart MCP server**

A port that is already taken does not cause a thrown error in Express 5; the failure shows up in the `err` argument of the `listen` callback. The one-file JavaScript server in Claude's MCP quickstart, `server.mjs`, therefore tests that argument, reports why it failed and stops:

```js
if (err) { console.error(`failed to listen on ${PORT}: ${err.message}`); process.exit(1); }
```

On success it announces its address, `http://localhost:3000/mcp` by default. The host it binds to is `127.0.0.1`, and setting the `PORT` environment variable replaces the default port of 3000.